While reviewing a colleague's pull request, a backend engineer at a travel booking site notices an empty object passed for the setting that governs resent reasoning. He suspects a required value is missing.

Nothing is missing. In the Claude beta Messages API, that object is `BetaThinkingBlockBinding`, which holds the controls for block binding. These controls decide what happens when a thinking block that the request sends back fails the conversation check, meaning the block was created in a different conversation or the messages before it have changed since.

Every field of `BetaThinkingBlockBinding` is optional, and an empty object `{}` means every default. His colleague's code is therefore valid and asks for default handling. For a failing block, the default of `BetaThinkingPrefixMismatchBehavior` is `"error"`, which fails the request with a 400 error.